`VideoClient`, the singleton client of the Zoom Video SDK for Web, has five session lifecycle methods. `init` initializes the SDK, `join` joins a session and `leave` leaves or ends it, and each of these three returns an `ExecutedResult`. `on` subscribes a callback to an event and `off` unsubscribes it, both returning `void`. The signatures below follow the partner-built Zoom plugin's API reference, with `?` marking optional parameters.

```
init(language, dependentAssets, options?)          -> ExecutedResult
join(topic, token, userName, password?, timeout?)  -> ExecutedResult
leave(end?)                                        -> ExecutedResult
on(event, callback)                                -> void
off(event, callback)                               -> void
```